A stored conversation can move up to the current Fable with its reasoning readable, but it cannot move back down that way. Thinking blocks from earlier models are read on the Claude API and, where offered, Google Cloud Vertex AI, whereas Claude Fable 5.1 and other earlier releases do not read the newer blocks. Replaying them from an unrelated account fails to work too, since only the producing account or a linked one qualifies. Every account is also subject to the check on edited earlier turns. These rules describe Claude Fable 5.2 (`claude-fable-5-2`).